**Q: A teammate told me that Claude batch jobs always take a full day to come back. Should I just schedule the pickup for tomorrow?**

That mixes up the maximum with the typical case. With the Message Batches API, which processes Messages API requests asynchronously, most batches complete within 1 hour. The 24-hour figure is the maximum processing time.

Waiting until the next day would often leave finished results sitting idle for many hours. Polling the batch's status lets you collect them soon after processing ends. In the Java SDK, `client.messages().batches().retrieve(batch.id())` returns the refreshed batch. Still, the one-hour figure covers most batches and not all of them, so any downstream step should tolerate a wait of up to 24 hours.